Lyro, Tidio's Claude-powered AI agent, works differently depending on the channel. In live chat it delivers responses within 5-20 seconds while addressing common questions. For email support, it relies on Claude's reasoning to handle complex issues that require specific actions. Tidio CTO Marcin Gwizdała said in Anthropic's customer story, "Function calling in Claude models helped understand constraints and make plans." The story does not specify which Claude versions were involved.